# Code Review Checklist for a Zoom Video SDK UI Toolkit Integration

The partner-built Zoom plugin for Claude includes a reference skill named `ui-toolkit/web`, which covers the Zoom Video SDK UI Toolkit, a ready-made video interface for web apps. The skill lists seven must-remember rules, four marked "Always" and three marked "Never". A reviewer can turn them into five questions.

**Where is the JWT created?** The JWT is the token that the app passes to the toolkit when joining a session. According to the rules, it is always generated server-side, and the SDK secret is never exposed client-side. Browser code that contains the secret fails this check.

**Which React version does the project use?** The rule reads "Always use React 18 (not 17/19)". The skill's installation note adds that React support depends on the toolkit version and advises checking the peer dependencies of the installed package.

**Is the stylesheet loaded?** Importing the toolkit's CSS file is one of the "Always" rules.

**Does anything call a component too early?** Components are the individual interface pieces, such as the control bar shown by `showControlsComponent()` or the chat panel shown by `showChatComponent()`. The rules forbid calling them before `joinSession`.

**Is there cleanup when the session ends?** Two rules apply here: `destroy()` must always be called on cleanup, and the `onSessionClosed` cleanup must never be skipped. The skill demonstrates a pattern that satisfies both in one line:

```javascript
uitoolkit.onSessionClosed(() => uitoolkit.destroy());
```

In that line, `uitoolkit` is the imported toolkit object, `onSessionClosed` fires when the session has ended, and `destroy()` cleans up the toolkit instance.